**Admin access through the `ant` CLI**

Admin access is the sign-in that a platform uses for the Admin API calls in Enterprise Frontier Safeguards (EFS, beta) storage setup on Google Cloud, namely registering an encryption key and saving buckets. A Console Admin API key can't save buckets or keys, so it is no substitute. The sequence clears `ANTHROPIC_API_KEY`, logs in under a profile called `admin`, and exports that profile's access token.

```bash
unset ANTHROPIC_API_KEY
ant auth login --profile admin --admin
export ANTHROPIC_AUTH_TOKEN=$(ant auth print-credentials \
  --profile admin --access-token)
```